`request_counts` is an attribute of a Message Batch object retrieved from the Claude API's Message Batches API with the Anthropic Python SDK. Its fields include `processing`, `succeeded` and `errored`. The `processing` count is useful for tracking progress during polling, while the other two summarize outcomes once the batch has ended. In the code, `client` is an `anthropic.Anthropic()` instance and `message_batch` is a batch created earlier.

```python
batch = client.messages.batches.retrieve(message_batch.id)
print(batch.request_counts.processing)
print(batch.request_counts.succeeded)
print(batch.request_counts.errored)
```